After finishing a bug fix for the Anthropic SDK for Rust, a freelance developer wonders why paperwork should stand between his patch and the project. The Individual Contributor License Agreement v2.2, kept as CLA.md in anthropics/anthropic-sdk-rust, gives the reason. Anthropic, PBC must have a signed Contributor License Agreement (CLA) on file from each Contributor, indicating agreement with the license terms. The stated purpose is to clarify the intellectual property license that comes with Contributions from any person or entity. The requirement applies to each Contributor, so it reaches him too. The agreement also says whom it serves: it is for his protection as a Contributor as well as for the protection of Anthropic, PBC and its users.